Three days after rerouting a shipyard's requests, a developer at an equipment-manuals assistant notices that the shipyard's own storage is still connected to its old workspace and suspects that the move failed.

This is the expected state on Claude Platform. Moving a customer's traffic off Enterprise Frontier Safeguards (EFS) doesn't detach a customer-held bucket. The bucket and any key remain attached to the linked workspace, meaning the workspace linked to the customer's user profile. The rerouted requests go through the workspace without EFS, which uses neither that bucket nor that key.

Archiving the linked workspace detaches the bucket. Archiving can't be undone, and afterward the workspace's files and message batch results can't be downloaded or deleted, although they still exist. Open Safety Cases should also be answered and closed first, since Anthropic might not read a response after the bucket is detached.